To trim her requests, Carmen sends the full tool list on the first call of her booking agent and a shorter list afterward. She also stamps the current time into the system prompt on every call.

Both habits conflict with extended thinking and tools in the Claude API, where the system prompt, the tools and the thinking configuration should match between calls of one conversation. On Claude Sonnet 5.5, each thinking block is bound to the system prompt, the tools array and every earlier message that produced it, so changing any of these leaves a replayed block mismatched. Accounts created on or after August 31, 2026 get a 400 by default, and older accounts can opt in with the `thinking-binding-controls-2026-08-01` beta header.

Carmen should define the system prompt, `tools` and `thinking` values once and pass those same values to the first request and every follow-up.